To log or block every shell command that comes from a skill in Claude Code, one hook event is not enough. A skill's shell command has two routes. It can run at load time as an injected command, or, in auto mode, a command that would otherwise need approval is held back during loading and Claude can execute it afterward as a tool call. The later route triggers `PreToolUse`, and the load-time route triggers `PreSkillShellCommand`, which requires v2.1.332 or later. Neither event covers the other's route, so the script belongs on both.